**Where the recording goes after you speak to Claude**

An IT administrator at a logistics company is writing a short internal FAQ for staff who use Claude for Work on their phones. One dispatcher has asked whether the audio from talking to Claude is stored somewhere afterward.

The feature in question is dictation on the Claude mobile apps, which turns a spoken prompt into text. For Anthropic's commercial products, such as Claude for Work and the Anthropic API, the answer has two parts. Anthropic deletes the audio recording once the speech has been converted to text. The text of the chat, however, is kept in accordance with Anthropic's retention periods. The administrator's FAQ entry should state both: the voice recording is removed after conversion, while the resulting words remain as part of the chat for as long as those retention periods apply.